**How would I write `health.check_interval` in YAML for a self-hosted Claude Managed Agents server, and what's its env var twin?**

Treat every dot in a key as one level of nesting, so this is the `check_interval` key in the `health` section:

```yaml
health:
  check_interval: 30s
```

For the variable, start with `CMA_`, capitalize the key, and swap each dot for two underscores. That yields `CMA_HEALTH__CHECK_INTERVAL`, just as `server.addr` yields `CMA_SERVER__ADDR`. Most settings have such a variable, though not all do.

When both are present, the variable wins over the file, and the file wins over the default (`60s` for this setting). On Docker Compose, avoid setting a variable for something that belongs in the settings file unless Anthropic's instructions tell you to, since `docker compose up` can fail.